**Anthropic Terraform provider: Claude Managed Agents resources**

The Anthropic Terraform provider manages Claude Platform resources as code, and its coverage includes Claude Managed Agents. Anthropic's beta announcement of Dec 3, 2026 named four examples of Managed Agents resources: agents, environments, vaults, and skills. They sit alongside the organization resources, such as workspaces, that the provider also handles. During the beta, resource types and arguments can change.